If a member types "budget draft" into chat search on a phone, those two words may or may not be sent in the request URL, depending on the app version. They are sent there when the app is Claude for Android earlier than 1.261123 or Claude for iOS earlier than 1.260916. For a Claude Enterprise organization with its own key, known as a customer-managed encryption key (CMEK), the consequence is that the words might be recorded in logs beyond the key's coverage. The remedy is for the member to update the app.